**Q: I didn't know our real labor rate during setup. I assume Claude for Manufacturing refuses to price quotes until I find it?**

It still prices them. A rate that the person answering didn't know is stored in the rates file as a placeholder, along with its assumption:

```markdown
- **Labor rate:** placeholder 62.00/hr - assumed from the FY25 budget, not confirmed
```

The `quote-build` skill prices on that figure and labels every line it touches "placeholder rate — not confirmed". The gaps list, which tracks what setup is still missing, names the placeholder but never its value. When you supply the real number, the rate becomes confirmed and the placeholder marker drops.